**A `reuse` condition that combines `claude/diff` and `claude/code_review`**

This `reuse` setting on a rule in a Claude Approvals policy file can keep people's approvals after a push, provided two things hold: the `claude/diff` classifier rates the change `trivial` or `same_intent`, and Claude's review of the new commit passes.

```yaml
# in .claude/approvals.yml, on a rule
    reuse:
      seats: "claude/diff <= same_intent AND claude/code_review = pass"
```

Two events still end an approval when the rules on the changed files use this condition. One is GitHub dismissing the approval at a push. The other is a force-push that changes the diff and replaces the approved commit, which is what a rebase, amend, or squash does.